A changed request and a missed prompt cache are separate events on the Claude Messages API, and each has its own signal. Hits and misses show up in `usage.cache_read_input_tokens`. Changes between one request and the one before it show up in the response's `diagnostics` field, supplied by the cache diagnostics feature. Before combining them, confirm two things about the turn: `previous_message_id` held an actual earlier response `id` instead of `null`, and the comparison ran to completion.